A bracketed number such as `[1]` in an answer from CAISey, CAIS's assistant, is a pointer into that answer's `citations` list. It refers to the entry whose `citation_number` equals the number. As described in `ask-caisey.md` of Anthropic's Claude for Financial Advisors plugin, the entry names the document in `file_name`, its pages in `page_numbers` and the citation's identifier in `citation_id`.